A project-scoped custom agent used to vanish whenever a Claude Code session was resumed from a different directory, and nothing told the user. The lookup considered only the folder the resume came from, and on a miss the session silently became the default agent. That describes Claude Code releases earlier than v2.1.216. Later versions also search the trusted original directory and print a warning when the agent can't be located.